Before approving a new container for production, a site reliability engineer named Dana is drawing its data-flow diagram. The developer told her the app "just calls a function to run the agent," but she needs to know which process makes network calls and which one touches the disk.

The function is `query()` in the Claude Agent SDK, and calling it starts a second process. The SDK spawns a separate `claude` CLI process inside the container and communicates with it over stdio, the standard input and output streams. That subprocess writes to local disk, and it calls api.anthropic.com over HTTPS.

Dana's diagram therefore runs from the client to the app, from the app to the `claude` subprocess over stdio, and then from the subprocess to two destinations: local disk and api.anthropic.com.